**One job that reads, another that writes**

Mei is the Primary Owner for a publisher's Claude Desktop deployment. She plans two automated jobs: a nightly one that only downloads the Enterprise Admin Console settings, and a release job that overwrites them. When she opens the key form under **Organization settings > API** on claude.ai, she can't find any permission that mentions the desktop configuration.

Both jobs call the Admin API, and an Admin API key gets its permissions from scopes. The `read:desktop_config` scope lets a key read the configuration, which covers the nightly job. The `write:desktop_config` scope lets a key replace it, so the release job needs that one.

Missing scopes are a sign to check the organization. Mei should confirm that she switched to the organization of her Claude Desktop deployment, then click **Create key** there. A request made with a key that lacks the required scope fails with `403`.